A podcast network plans an agent that works through a season of episodes, drafting show notes across a long session, and asks what becomes of the session record once the season is finished.

In Claude Managed Agents (`/v1/agents`, `/v1/sessions`, `/v1/environments`), sessions are stateful resources, and their transcripts persist until you delete them. Removing finished sessions is the network's job.

Managed Agents is not eligible for zero data retention (ZDR), with a single exception: self-hosted Managed Agents under Legacy ZDR. It is not eligible for HIPAA readiness at all. These limits apply to every Managed Agents sub-feature.

Availability can be narrower too. Under Enterprise Frontier Safeguards ZDR (EFS ZDR, in beta), or with Anthropic Human Review off, Anthropic's Claude Managed Agents service runs sessions only in some workspaces.